# Decision guide: publishing or sharing a legacy Claude artifact

A legacy artifact is a Claude artifact made in a chat that shows "Publish" or "Share & copy link" instead of the "Share" that other artifacts use. Your plan determines which of the two you get, and they reach very different audiences.

| | Free, Pro, Max, Ultra | Team, Enterprise |
|---|---|---|
| Control | "Publish" | "Share & copy link" |
| Steps | Open the artifact, click "Publish," then copy and send the public link | Open the artifact, click "Share," then click "Share & copy link" |
| Audience | Anyone with the link | Users in your organization |
| Sign-in | None needed to view and use it | Their Team or Enterprise account |

**If your readers have no Claude account,** publishing suits them. They can view and use the artifact directly, and they are asked to sign up only for features that use Claude.

**If you want to find the artifact again outside its chat,** publishing helps there too, because it adds the artifact to Artifacts or your library (claude.ai/artifacts).

**If your readers are colleagues on a Team or Enterprise plan,** use "Share & copy link." Review the chat first: viewers also get access to its attachments and files, so check for sensitive documents. When the artifact was made in a project, viewers need access to that project as well.

**If your readers are outside your Team or Enterprise organization,** a "Share & copy link" link won't open for them. That holds even when External sharing, the setting that permits link sharing beyond the organization, is on.